A developer has written a moderation prompt for the Claude API and wants to know whether it correctly flags "Congratulations! You have won a $1,000 gift card. Click here to claim your prize!" while letting "I hate Mondays." through. Deciding which class each comment belongs to is classification, so the accuracy question can be answered with the methods used for classification tasks. Anthropic outlines those techniques in the classification recipe of the Claude Cookbook.